A contract-summarizing service sends long documents to Claude, and its monitoring vendor accepts only so much data in each trace entry. The backend is written in Go, with a Java admin tool beside it, and the developer wants Anthropic's exports to stay within the vendor's limit.

The control sits on the telemetry destination, the record that tells the Claude API where to send OpenTelemetry spans. In the Admin API request that creates the destination, set `traces.max_content_bytes` to a size in bytes that the observability platform accepts. The matching Console field, **Maximum content size in MB**, is the most content that the API sends in each span, and it appears when **Span content** is **Full content**.

Spelling depends on the SDK language. In Go and C#, the field is `Traces.MaxContentBytes`. In Java and PHP, it is `traces.maxContentBytes`. The request value is in bytes, although the Console field is in MB.